**Which scripts write `trajectory/scores.tsv`**

`trajectory/scores.tsv` comes out of the report step in the claude-api skill's `/claude-api hillclimb` loop, the cycle of running an eval, changing a Claude app and running the eval again. The full viewer, `build-report.mjs`, writes it. The lite builder, `build-report-lite.mjs`, which is used when the full viewer is not on disk, writes it as well. The file is therefore produced whichever of the two builders generated the round's report.